The trade-study-report skill in Claude for Manufacturing directs Claude to maintain two separate lists from the start of a trade study to its end. The first, the ranked comparison, contains only options that meet every hard requirement. The second, the constraint compliance summary, holds each disqualified option together with the specific requirement it violated, named plainly. A disqualified option does not appear at the bottom of the ranking with a low score; it belongs in the summary alone.